Stream-handling code copied from a standard Claude API call in PHP does not carry over unchanged to a beta call. The standard version checks events against classes in `Anthropic\Messages`, such as `RawContentBlockDeltaEvent` and `TextDelta`, and builds its final message with `MessageAccumulator::forMessages()`. For a stream that comes from `->beta->messages` in Anthropic's PHP SDK, both references are swapped. The event and delta classes become the ones with a `Beta` prefix under `Anthropic\Beta\Messages`, and the accumulator's factory method becomes `MessageAccumulator::forBetaMessages()`.